**Worked example: sending a template on WhatsApp with the Sent connector for Claude**

The listing for Sent, a messaging connector in the Claude marketplace, suggests this prompt:

> "Send the `order_shipped` template to +14155550123 on WhatsApp, then check if it was delivered."

The request draws on three of the connector's capabilities.

**Finding the template.** The Sent connector sends template messages, and a template can have variables. Claude can get a template and its variables by ID or by name. This prompt supplies the name `order_shipped`, which fits `templates.get_by_name`. Had the name been unknown, Claude could search templates by name, status or category. The remaining template tools are `templates.list`, `templates.get` and `templates.delete`, and the connector can delete unused templates.

**Sending the message.** The tool for this step is `messages.send`. Here the user has picked WhatsApp as the channel, but the choice can instead be left to smart routing, which selects the channel. One recipient appears in this prompt, though a send can address many. A send can also be scheduled up to 30 days ahead. The message goes to a real recipient, and a recipient who has opted out is blocked automatically.

**Checking delivery.** The connector shows a message's content, channel, status and delivery events, and its other message tools are `messages.get` and `messages.activities.list`. A delivery event is one of five values: queued, sent, delivered, read or failed. The second half of the prompt asks whether the message has reached delivered.